A hotel group has a Python pricing script, a TypeScript guest app, a C# front-desk program and a PHP reservations site. One ticket covers all four: make the backup model's speed empty. Each maintainer asks how to spell that.

A fallback entry names the model that takes a request after Claude refuses it, and every Claude SDK has its own form for a null `speed`:

```python
{"model": model, "speed": None}
```

```typescript
{ model, speed: null }
```

```csharp
new BetaFallbackParam(model) { Speed = null }
```

```php
BetaFallbackParam::with(model: $model)->withSpeed(null)
```

In client-side fallback, null removes `speed` from the retry of a fast mode request, giving standard speed. In server-side fallback, null means standard speed with the `server-side-fallback-2026-07-01` beta, and counts as not set with `server-side-fallback-2026-06-01`. Maintainers using the server-side method should confirm their beta.